# Code review: a tool-call counter mod for Claude Code (JavaScript)

The submission is the hooks module of a Claude Code mod, a plugin whose event handlers (hooks) run inside Claude Code.

```javascript
let calls = 0

export function register(on) {
  on('tool.call', async ($, e, next) => {
    calls += 1
    $.ui.invalidate('ui.render')
    return next(e)
  })

  on('ui.render', { component: 'Spinner' }, async ($, e, next) => {
    return next({ ...e, props: { ...e.props, suffix: ' · tool calls: ' + calls + '…' } })
  })
}
```

**The `tool.call` hook observes.** It adds one to `calls` and passes `e` to `next` untouched, so the tool runs as usual. That suits a counter.

**The `ui.render` hook rewrites.** It passes along a modified event whose `suffix` puts the count after the spinner's word, and Claude Code's own spinner stays in place.

**Neither hook answers.** Answering is a hook's third option: handling the event itself so the usual behavior doesn't run, as when refusing a command. A counter has no reason to do that.

**Outside effects are visible to reviewers.** The redraw request, `$.ui.invalidate('ui.render')`, asks Claude Code to draw the interface again. A hook must call the mods API to draw, add a command, call a model, read a file, start a process, or make a network request. Since it has no other way, anyone can list this mod's behavior before installing it:

```bash
claude plugin validate ./first-mod
```

The `hooks:` and `calls:` lines show the events handled and the requests made.

**One limit to state for users.** The count is only ever displayed as a drawing. Under `claude -p` and the Agent SDK, the hooks run but nobody sees the count. Over Remote Control from claude.ai or the mobile app, the hooks run in the session on the user's machine, and the count appears in that machine's terminal.